**Work that carries on for a call nobody is waiting for**

Midway through a deploy tool's execution, the session is interrupted. The client's code goes on deploying, and the output it eventually submits is ignored by the server. In a self-hosted setup, the worker can still execute the call as well. What happened is that the server closed the call, something it can do in Claude Managed Agents (beta) sessions using async tools, the setting for letting the agent continue during open calls. The sign for a client to look out for is the server's error result for that call.